**Q: Session threads in the Claude Platform's beta Bedrock API: which calls list, fetch and archive them?**

Threads are nested under the session they belong to, so every thread path in the beta Bedrock API starts with `/anthropic/v1/sessions/{session_id}/threads`. List Session Threads and Get Session Thread use `GET`, and Archive Session Thread uses `POST`.

```
GET  /anthropic/v1/sessions/{session_id}/threads
GET  /anthropic/v1/sessions/{session_id}/threads/{thread_id}
POST /anthropic/v1/sessions/{session_id}/threads/{thread_id}/archive
```

Listing needs only the `{session_id}` in the path. Fetching or archiving one thread needs both the `{session_id}` and the `{thread_id}`, and archiving appends `/archive` to the thread's own path.